The event deltas feature of Claude Managed Agents (beta) fits interfaces that should show an agent's response during generation. It adds incremental text to the session event stream, which otherwise emits each `agent.message` only once the model request behind it has completed. The added text is a preview: a best-effort aid for display, with no standing as a record. The buffered `agent.message` still arrives when the request completes and remains the authoritative version of what the agent said.